**Q: I kicked off a Claude Code session on our self-hosted environment from my desktop at the office, and now I only have my laptop with me. I figured CLI follow-ups have to come from the computer that launched the session. Am I stuck?**

You aren't. The follow-up command has no tie to the machine that started the session. It works from any machine where you're logged in with `claude auth login`, so log in on the laptop and run:

```bash
claude -p "your message" --cloud <session-id>
```

The command posts one message to the running session identified by `<session-id>`. Self-hosted environments, which run Claude Code cloud sessions on your organization's own infrastructure, are in public beta on Team and Enterprise plans.